A private banker looks after a couple whose wealth is spread over several accounts and several entities, with both stocks and stakes in private funds. Looking at any single account tells her little. She wants to see the whole family's position added together.

The Addepar MCP listing on the Claude marketplace speaks to this directly. It says that, unlike tools that analyze accounts in isolation, Addepar understands the ownership structures and relationships connecting a client's complete portfolio. According to the listing, this allows Claude to provide a consolidated household view across accounts and entities, including public and private investments. So the banker can ask Claude about the household as a whole, through the connector, which includes a tool named `get_ownership_graph`.